During a pilot, a desktop support technician asks Claude to read a labeled PDF on SharePoint, expecting a refusal. Claude reads it. She had added the label's GUID to the configuration the day before.

When Claude Desktop's local Microsoft 365 connector returns content carrying a listed Microsoft Purview sensitivity label, there are three causes to check:

* **The list is misplaced or misspelled.** It may be inside `toolPolicy`, on another kind of entry, or under a wrong field name. `sensitivityLabels` belongs inside the Microsoft 365 entry in `managedMcpServers`. With this mistake, nothing is blocked and managed devices show no error.
* **The device runs an earlier Claude Desktop version.** Files are checked from 2.37337.1 and email from 5.1231.0, and versions before 2.37337.1 ignore the list.
* **Microsoft reported no label, or a different label, for the item.**